A 400 error after moving code off Claude Haiku 4.5 may come from a request that sets one of these parameters:

```
temperature
top_p
top_k
budget_tokens
```

The last one controls manual extended thinking. Prefilling the assistant message, meaning writing the start of the reply in the request, can trigger the same error. Anthropic gives this warning, worded as "can return a 400 error," for Claude Haiku 5.5.